A small company sells a scheduling tool to businesses and exposes it as a Model Context Protocol (MCP) server protected by Auth0. Customers keep asking whether their staff can connect with the company sign-in they already use, without approving the server one person at a time.

That is the MCP Enterprise-Managed Authorization extension, in which the customer's identity provider issues an ID-JAG (Identity Assertion JWT Authorization Grant) and the server's authorization server exchanges it for an access token. Auth0 takes the accepting role through Cross App Access for Resource Apps. It validates ID-JAGs that come from an external OIDC or SAML enterprise connection, so the customer's identity provider is the issuer.

The feature is in early access, on the Enterprise, B2B Pro, and B2B Essential plans. The team's first step is confirming that its Auth0 plan is one of those three.